**Q: While our customer-serving org waits on EFS approval, is there any harm in peeking at the Verification Portal from our internal org? We're on Claude Platform.**

There can be. Opening the Verification Portal from the internal organization before approval can block the link between your two organizations, so stay out of it from that side for now.

On Claude Platform, the order for Enterprise Frontier Safeguards (EFS, in beta) is as follows. A company that serves its customers from a separate organization submits the application from that customer-serving organization. Once Anthropic approves it, the company links its internal organization. Any other Claude organizations you have can likewise be linked after approval.